"Common Issues and Solutions" is a troubleshooting guide for the Zoom Video SDK on Linux. It ships inside the Zoom plugin, a partner-built Claude plugin in the GitHub repository anthropics/knowledge-work-plugins, at `skills/video-sdk/linux/troubleshooting/common-issues.md` within the plugin. Its topics are session join problems, audio, video, build and memory issues, SDK initialization error 7, the need for a GLib main loop, the rule about which thread may call the SDK, and a table of error codes.